**Hosts marked "Partial" for MCP Apps**

Partial support for inline interactive HTML interfaces, provided by the MCP Apps extension (`io.modelcontextprotocol/ui`), is recorded for two host applications in the community-maintained Extension Support Matrix of the Model Context Protocol (MCP): Kiro and Cherry Studio. Of those two, Cherry Studio carries a second "Partial" mark, in the column for Skills over MCP (`io.modelcontextprotocol/skills`), which covers skill discovery and reading skill files.